`mcp_server_name` is the field that links an `mcp_toolset` entry to a declared MCP (Model Context Protocol) server in Claude Managed Agents (beta). Its value matches the `name` of an entry in `mcp_servers`, and placing the entry in the agent's `tools` array gives the agent that server's tools. In this TypeScript call, `"my-tools"` appears in both places.

```typescript
const agent = await client.beta.agents.create({
  name: "MCP Agent",
  model: "claude-opus-5-6",
  mcp_servers: [
    { type: "url", name: "my-tools", url: "https://my-mcp-server.example.com/sse" },
  ],
  tools: [{ type: "mcp_toolset", mcp_server_name: "my-tools" }],
});
```